The `/claim-chart` skill in Anthropic's litigation-legal plugin tells Claude to place a notice at the top of every output, with the instruction "Do not drop it. Do not soften it." The notice states that the chart is a draft for attorney analysis and verification, not a filed contention, an MSJ (motion for summary judgment) brief, an opening statement, or a legal opinion. It adds that every mapping is a lead for the attorney to verify, and that gap detection is a starting point for discovery or a motion rather than a conclusion about the merits.